A museum wants its exhibit-research agent to reach only a few approved archive sites. The developer needs to know how many places that rule must be written when tools run on the museum's servers.

For a Claude Managed Agents self-hosted sandbox, there are two separate paths to the internet.

The first is traffic leaving the sandbox, such as a download started from `bash`. It has no default restriction: egress is whatever your VPC or firewall allows, so you write those rules yourself.

The second is the `web_search` and `web_fetch` tools. They run on Anthropic's servers, in both self-hosted and cloud environments, so the museum's firewall doesn't control them. They are governed by the agent toolset, where `enabled` turns each tool on or off and `allowed_domains` / `blocked_domains` limit the sites, and by the organization's web settings on the Console's Capabilities page.